**"Allow for all tasks" grayed out in Claude Cowork**

A member working in Claude Cowork may see "Allow for all tasks" grayed out for a write-capable connector tool. The tool isn't blocked. It runs, and the member gives approval for each task separately. Custom roles on Claude Enterprise plans can't restore the option through their connector grants. This behavior means the organization has left off the Cowork setting called Allow "Always allow" for connector tools.